The Tool search tool, combined with `defer_loading` on an MCP toolset, is an option to weigh for large tool sets in the MCP connector (beta) of the Claude Messages API. The situation it suits is dozens of tools across several Model Context Protocol (MCP) servers. With the two enabled together, only the tools relevant to a given query are surfaced. A toolset turns on deferral through `default_config`:

```json
{
  "type": "mcp_toolset",
  "mcp_server_name": "mcp-server-2",
  "default_config": {
    "defer_loading": true
  }
}
```